**Code review: moving an invoice extractor from Claude Opus 4.5 to Claude Opus 5.6 (Python SDK)**

The pull request swaps the model ID in a Messages API call and changes nothing else. In this code, `fmt` is a schema dictionary describing the structured output, the JSON shape that the response must follow.

```python
client.messages.create(
    model="claude-opus-5-6",
    max_tokens=1024,
    temperature=0.2,
    output_format=fmt,
    messages=[
        {"role": "user", "content": invoice_text},
        {"role": "assistant", "content": "{"},
    ],
)
```

**Comment 1, `temperature`.** Delete this argument. Claude Opus 5.6 can answer with a 400 error when a request includes `temperature`, `top_p`, or `top_k`. Resetting the value to its default doesn't make it safe. Describe the behavior you want in the prompt.

**Comment 2, the final message.** Ending the request with a partly written assistant turn is called prefill, and Claude Opus 5.6 returns a 400 error for it. Structured outputs or system prompt instructions replace it. This call already asks for a structured output, so remove the message.

**Comment 3, `output_format`.** This parameter is deprecated, and its value belongs in `output_config.format`. Python SDK v1.0 and later raise a `TypeError` when `output_format` is a schema dictionary, as it is here. If the parameter is sent in the request body, the API returns a 400 error unless the `structured-outputs-2025-11-13` beta header is present.

**Suggested version:**

```python
client.messages.create(
    model="claude-opus-5-6",
    max_tokens=1024,
    output_config={"format": fmt},
    messages=[{"role": "user", "content": invoice_text}],
)
```

**No change requested elsewhere.** Calls that hand `output_format` a Pydantic model through `parse()` or `stream()` can stay as written. The Python SDK sends that value as `output_config`, so those calls need no beta header.